A golf club's tee-time assistant has run for years on a single virtual machine. Its maintainer has read that the token-refreshing tool for SPIRE runs as a sidecar, and is pricing a container setup just to host it.

No containers are required. SPIRE-based Workload Identity Federation for the Claude API applies anywhere SPIRE Agent runs, including virtual machines and bare-metal hosts. The tool is spiffe-helper, which fetches a JWT-SVID (the workload's signed identity token) from the agent socket, writes it to a file, and refetches it before expiry. The sidecar container is its Kubernetes form.

On VMs and bare metal, spiffe-helper runs as a system service alongside the workload, and both point at a shared directory. With `cert_dir = "/var/run/secrets/anthropic.com"` and `jwt_svid_file_name = "token"` in `helper.conf`, the assistant's environment sets `ANTHROPIC_IDENTITY_TOKEN_FILE=/var/run/secrets/anthropic.com/token`.